**Which project number goes where in the EFS data controls update?**

*Our buckets live in a different Google Cloud project from the one calling Claude, and we skipped the encryption key.*

For Enterprise Frontier Safeguards (EFS, in beta) on Google Cloud, the first argument identifies the project that calls Claude. Each region's bucket entry holds the bucket's name and project number, both taken from Terraform's output. Key IDs are listed per region under `cmek`, the customer-managed encryption key settings, which you omit entirely when you created no key. In the Python SDK:

```python
client = anthropic.Anthropic()

controls = client.beta.organization.providers.google.projects.data_controls.update(
    "123456789012",  # project that calls Claude
    storage={
        "type": "enabled",
        "buckets": {
            "us": {
                "project_number": "BUCKET_PROJECT_NUMBER",
                "bucket_name": "YOUR_BUCKET_US",
            },
        },
    },
)
```